"Please send me the token for our Claude rollout," reads the ticket on Amara's queue. She is the cloud engineer at a publishing house, and she isn't sure what to create in AWS or whether she must configure single sign-on first.

The rollout uses Claude Desktop on 3P (third-party inference) with Amazon Bedrock Mantle, Bedrock's Anthropic-native API surface, so the AWS side takes two steps:

1. Enable Claude models in the AWS account, as for the standard Amazon Bedrock provider, and skip the IAM Identity Center steps.
2. In the Amazon Bedrock console for that same account, go to **API keys** and generate a key.

That Amazon Bedrock API key is the Mantle bearer token. It can be a long-term or a short-term key, and the API keys page in the AWS documentation helps Amara choose between the two.